**When to migrate gateway SSO settings in Claude Desktop on 3P**

A fleet in which some desktops still run an older Claude Desktop release should not yet move its identity-provider settings to the newer keys. Wait until all machines are on a release that reads `inferenceIdpOidc` and the credential kind `external-idp`, then configure those two together. They replace the deprecated `inferenceGatewayOidc` key. There is no deadline forcing the move: `inferenceGatewayOidc` continues to function, and its removal date has not been set.

```json
"inferenceCredentialKind": "external-idp"
```